**Do I have to commit everything before running ultrareview? I assumed it only looks at commits.**

You don't have to commit first. In any git repository, run Claude Code's ultrareview with no argument:

```text
/code-review ultra
```

It reviews the diff between your current branch and the default branch, and that diff includes uncommitted changes and staged changes. Work in progress that you haven't committed is part of the review.

One exception to keep in mind: a branch review uploads your repository state to a cloud sandbox, and uncommitted changes in files named like credentials or keys, such as `.env` and `*.tfvars` files, fall under separate upload rules. Ultrareview is a research preview and requires a claude.ai sign-in.